Analysts using a research assistant on Claude Fable 5.2 load a big document set, ask a question, then think for 10 or 15 minutes. The developer plans to pay for the longer-lived prompt cache to cover those pauses.

On Claude Fable 5.2, Claude Fable 5.1 and their Mythos counterparts, there is usually a cheaper route across 5-60 minute gaps. Cache reads on these models cost 0.025× the base input price. A read is therefore nearly free, and a miss is far more expensive relative to a hit.

Instead of paying the 2× write for the 1-hour lifetime (TTL), keep the default 5-minute TTL and send a keep-alive: while idle, repeat the previous request with `max_tokens: 0` shortly before expiry. At these models' prices this beats the 1-hour TTL unless pauses regularly approach an hour. The analysts' short breaks favor the keep-alive.